**Q: I paid for Claude Pro two weeks ago. If I jump to Max now, do I lose that money, and what exactly will I be charged?**

The unused part isn't lost. When you upgrade from Claude Pro to Claude Max, your billing cycle restarts on the day of the upgrade. You're charged for one full billing cycle of Max, reduced by a prorated credit, which is an amount matching the unused time left on your Pro plan.

Subscriptions bought through Google Play are an exception. There you won't see a discounted charge: you pay the full price of the new plan, and the unused value of the old plan becomes extra days on the new one.